**`$.ui.mount` in Claude Code mod tests**

`$.ui.mount` is the call that a TypeScript test for a Claude Code mod uses to draw one of the mod's render sites, such as a pane. It draws the site through the mod's own `ui.render` hook and returns a handle. That handle has methods to press, type into and find the elements that were drawn. The test imports from `claude-code/testing` and runs with `claude plugin test`.

```typescript
import { expect, test } from 'claude-code/testing'

test('the second tab draws a count', async ($, on) => {
  on('store.get', () => ({ value: 7 }))
  const ui = await $.ui.mount({
    plugin: 'hello-tabs',
    component: 'Pane',
    requestId: 'hello-tabs',
    surface: 'terminal',
    viewport: { columns: 100, rows: 30 },
    props: {
      title: 'Hello tabs',
      isFocused: true,
      bodyColumns: 60,
      placement: 'inline',
      scroll: { offset: 0, bodyRows: 10 },
      view: {},
    },
  })
  await ui.press({ key: 'tab-two' })
  expect(await ui.find({ type: 'Text', text: /^Count: \d+$/ })).toBeDefined()
})
```